Copying an existing provider block looked like a quick start for the developer of a car-repair quoting tool. She swapped in her admin login to manage company-wide settings but left the line that names a workspace.

In the beta Anthropic Terraform provider (`anthropics/anthropic`) on the Claude API, a block that uses an organization-level credential, such as an `org:admin` login, can't set `workspace_id`. The line has to go:

```hcl
provider "anthropic" {
  alias           = "admin"
  organization_id = var.organization_id
  profile         = "admin"
}
```

One exception exists, from provider 0.2.0. An API key that isn't scoped to a workspace may be paired with `workspace_id`, and it acts in the workspace that the argument names. An Admin API key doesn't qualify. Outside that exception, `workspace_id` doesn't choose the workspace: the credential does, and the provider stops if the two differ.